**Intuit QuickBooks for Claude: an overview**

Intuit QuickBooks is a plugin listed in the Claude marketplace at claude.com/marketplace/plugins/quickbooks-labs. Its listing opens with a one-line statement of purpose: "Do your QuickBooks Online bookkeeping in Claude." The capabilities described here are those the listing claims.

*Starting without a company.* The listing addresses people who have not used QuickBooks before. A newcomer can create their company right in Claude and then connect their bank to get started.

*Routine bookkeeping.* The listing says the plugin can categorize transactions, match them, and reconcile accounts. In ordinary bookkeeping terms, categorizing assigns a transaction to the right kind of income or spending. Matching pairs a transaction with the record it corresponds to. Reconciling checks that an account's books agree with its statement.

*Reporting.* The plugin can also run reports. The listing names several as examples:

- P&L, short for profit and loss, which sets income against expenses
- the balance sheet
- cash flow
- A/R aging, where A/R means accounts receivable, the money customers owe the business, sorted by how long it has been outstanding
- A/P aging, where A/P means accounts payable, the money the business owes others, sorted the same way

The listing introduces these with the words "reports like", so it presents them as examples of the reports the plugin runs. Taken together, the listing describes setting up a company, keeping its transactions in order and running these reports, all done in Claude.